**Briefing for a new central agent team**

*Subject: the `CONTRIBUTING-skills.md` template from the single-agent-loop-kit*

The repository anthropics/single-agent-loop-kit ships a template at `skill/templates/CONTRIBUTING-skills.md` for organizations in which many teams contribute to one agent. It records who owns what and what must be true before a skill or tool ships. Its names and paths are meant to be adapted to the repository that adopts it. These are the points that bear most directly on the central team.

**Size and scope.** The template advises keeping the central team small. The team is responsible for end-to-end quality. Writing every skill is not its job.

**Requests to change the system prompt.** Other teams ask for a change by opening a request that includes the failing eval task behind it. The central team's first move is to try a skill, a tool result or a deletion. Adding sentences to the system prompt is the last resort.

**Retirement.** Two rules remove skills over time. The first is triggered by every model upgrade: each skill's owner reruns the with-and-without test, which compares scores with the skill and without it, and deletes skills that no longer help. That work falls to the owners. The second rule is about use: skills that nobody has loaded in a quarter get deleted. To see usage, run:

```
/skill-doctor
```

The kit's README labels the repository a reference implementation that is not maintained and not accepting contributions.